**Design note: a release-notes research agent on Claude Managed Agents**

*Goal.* The agent checks a known vendor site for release notes and compares them with a local project containing notebooks and screenshots.

*Toolset.* We use `agent_toolset_20260401`. The suffix identifies a fixed version: the toolset is static, and Anthropic creates a new version when the underlying tools change, so this identifier tells us precisely what the agent has.

*Local work.* Three built-in tools cover it. `glob` matches files quickly by glob pattern, `grep` searches text by regex, and `read` opens files from the local filesystem, including Jupyter notebooks and images as well as text and PDFs.

*Web work.* The two web tools have separate jobs. `web_search` looks across the web for information and is the tool for finding pages. `web_fetch` pulls content from a URL and is the tool for reading one. We already have the URLs, so only `web_fetch` is enabled. Tools in this set can be toggled one by one with `enabled`:

```json
{
  "type": "agent_toolset_20260401",
  "default_config": { "enabled": true, "permission_policy": { "type": "auto" } },
  "configs": [
    { "name": "web_fetch", "enabled": true },
    { "name": "web_search", "enabled": false }
  ]
}
```

*Site restrictions to add.* The web tools accept `allowed_domains` and `blocked_domains`. Because the vendor site is known in advance, it goes in `allowed_domains` for `web_fetch`.

*Networking.* Among an environment's `networking` options, `limited` is the single one that restricts the web tools. If we choose it, the vendor site must also be listed in the environment's `allowed_hosts`.